People who want to work alongside their teammates with an AI assistant from Anthropic have a specific route for that: creating a Team account for Claude. Anthropic's homepage offers it as the counterpart to using Claude by yourself for personal purposes.